Across Taskrabbit's range of home services, Claude can check whether a service is available, give pricing based on the user's location, and hold scoping conversations, in which it asks questions to understand what the user needs. All three are included in the currently supported capabilities of the Taskrabbit MCP connector, which appears on the Claude marketplace under the title Taskrabbit Booking Assistance.